Stop in Linear arrives as a `prompted` event whose activity carries this field:

```
signal: "stop"
```

Handled as an ordinary prompt, it would start a second session. In the Linear × Claude Managed Agents bridge quickstart, `src/agent.ts` remembers which Claude session is working on each Linear session, sends that session `user.interrupt`, and posts "Stopped." The interrupt is best effort. When the interrupted session idles, the idle webhook skips its half-finished text.